An abstract account of a task leads to an abstract skill, so Claude is told to ask about one real occurrence when the owner hasn't just done the work in the chat. The suggested opening asks the owner to walk through the last time they did it and to say what they opened first. Follow-up questions concern what happened next on that occasion rather than the usual routine. This approach is set out in "Capturing the Task", a reference file of the `build-agent` skill in Anthropic's Small Business plugin.